The monitoring setup for a crowdfunding platform's campaign-review agents pages someone whenever the server logs an expiry warning. Its developer assumes that the first page marks the earliest day the credential can be refreshed.

The renewal window actually opens a month earlier. In a Kubernetes install of self-hosted Claude Managed Agents, an environment key (the credential used to poll the server for work) is valid for 365 days. The server chart's `helm upgrade` stores a new key for the charts once their key expires within 60 days.

Logging starts later. Only in the key's last 30 days does the server write a warning on each request that uses the key, beginning with:

```
environment key is within 30 days of expiry
```

A calendar reminder at 60 days before expiry gives the team the full window, and the log alert can serve as the fallback.